**Q: I track per-connector overrides for the Claude Science desktop app. Which compliance updates show specific featured connectors being switched on or off, and what shape are the values?**

Two update types cover this, both in the `updates` array of `ClaudeOrganizationSettingsUpdated` activities from the Claude API's `GET /v1/compliance/activities`. `claude_science_featured_connectors_enabled_list_changed` records a change to the list of featured connectors individually turned on for members in the standalone Claude Science desktop app. `claude_science_featured_connectors_disabled_list_changed` does the same for the list of those individually turned off.

The values aren't booleans. `previous_value` and `current_value` are optional arrays of strings holding connector ids, before and after the change. Null and an empty list both mean none, so normalize null to `[]` before you diff the two lists.